Ranking by savings ceiling tells a Claude API developer which cost levers have the most potential, and the shortlist is labeled that way because it is not a work order. Application follows a separate, fixed sequence. Free wins, which cut cost without lowering output quality, go first, starting with prompt caching. Tradeoffs, including effort and model choice, go last, since each changes what the model can do and overshooting costs quality.